Anyone on your side with read access to the bucket could see the text of prompts and responses, potentially including requests that never led to a Safety Case, one of the records your team reviews. Anthropic's identities, by contrast, can't read that text in your bucket. These readable copies are Transcripts in the Enterprise Frontier Safeguards beta, and their scope is why you should decide ahead of time who can read the bucket that receives them.